A 502 marked `parent_unavailable` does not prove the request stayed home: it may have been sent. The code means the tunnel through the parent proxy failed before a response, or did not open for a reason other than a refusal. A refusal, meaning the parent met the CONNECT with 407 or a 403 besides `403 unlisted`, is reported as 403 `parent_refused`. Skipping CONNECT altogether under `--parent-proxy` yields 403 `tunnel_required`, whatever the method. These are `X-Deny-Reason` values from srt-proxy, part of Anthropic's Sandbox Runtime.